**I already have an agent running on the Claude Agent SDK. Is moving to Claude Managed Agents a total rewrite with new concepts?**

No. The Claude Agent SDK and Claude Managed Agents (in beta, header `managed-agents-2026-04-01`) are organized around the same three ideas: agents, tools and sessions. What differs is where the agent executes. With the Agent SDK, it lives in a process that you operate. With Managed Agents, it runs on Anthropic's infrastructure.

The bulk of the work is translation: you take each SDK configuration object and find its counterpart on the API side. In Python, for instance, `ClaudeAgentOptions(...)` turns into a `client.beta.agents.create(...)` call, and `ClaudeSDKClient(...)` or `query(...)` turns into `client.beta.sessions.create(...)` followed by an exchange of events.